**Q: Our developers use the Claude Code extension for VS Code. It bundles its own Claude Code, so is that enough for Claude for Government, and how do I check its version?**

Extension users who sign in through the Claude for Government gateway in a terminal need the standalone Claude Code command-line tool. The copy of Claude Code that the extension runs still matters: it follows the device's managed settings, and it must also meet the minimum version for this setup, 2.1.336.

To find the version of the bundled copy, open VS Code's **Extensions** view, where the extension's version number is the bundled version. For the standalone tool, run `claude --version` in a terminal. Claude Code in Claude for Government is in early access.